The first trial request from a furniture retailer's product-description generator to Claude Fable 5.2 comes back as a 400 `invalid_request_error`. The same prompt succeeds on Claude Opus 5 from the same Claude API workspace.

The organization has a legacy zero data retention (Legacy ZDR) arrangement. Claude Opus 5 is available under Legacy ZDR. Claude Fable 5.2 requires 30-day data retention and isn't available under Legacy ZDR unless Anthropic expressly authorizes it. On the Claude API, a Claude Fable 5.2 request from an organization or workspace without 30-day retention returns this error.

Editing the prompt won't resolve it. The retailer either enables 30-day retention for the workspace or confirms eligibility with its Anthropic account team. For any organization on Legacy ZDR, that step comes before the rest of the migration from Claude Opus 5.